**Q: My OAuth app is a public client with no secret. Can Anthropic still authenticate the token refresh for a Managed Agents credential?**

Yes. On an `mcp_oauth` vault credential in Claude Managed Agents (beta, header `managed-agents-2026-04-01`), Anthropic refreshes expired access tokens when you supply a `refresh` block, and `refresh.token_endpoint_auth.type` says how that refresh call authenticates:

| Value | Meaning |
|---|---|
| `none` | Public client |
| `client_secret_basic` | HTTP Basic authentication with the client secret |
| `client_secret_post` | Client secret in the POST body |

Your app uses `none`. For comparison, a client that sends its secret in the body puts this inside `refresh` in Python:

```python
"token_endpoint_auth": {
    "type": "client_secret_post",
    "client_secret": "abc123...",
},
```